**I'm drafting a change ticket. What's the sequence for installing the self-hosted Claude Managed Agents egress gateway on Kubernetes, and is any part destructive?**

Installing `cma-egress`, the proxy between sandboxes and the internet, takes five steps in this order:

1. Build and push the `$REGISTRY/cma-egress:$TAG` image from `kubernetes/egress/Dockerfile`.
2. Create the certificate authority and the gateway key.
3. Remove the sandboxes of earlier sessions.
4. Turn on the server's side in `cma-server-values.yaml`.
5. Turn on the sandboxes' side in `cma-values.yaml`.

Step 3 is destructive. It permanently deletes the `/workspace` files of every session in the environment, finished ones included, so copy what you need beforehand. An environment that has run no sessions can skip it. The build command for step 1 is:

```bash
docker buildx build --platform "$PLATFORM" -f kubernetes/egress/Dockerfile -t "$REGISTRY/cma-egress:$TAG" --push .
```